# Design Note: What MCP Server Cards Were Meant to Fix

**Status.** SEP-2127, "MCP Server Cards - HTTP Server Discovery", is an Extensions Track proposal for the Model Context Protocol (MCP). It was created on 2026-01-21 and reached Final status. The text records the design as accepted and does not track later protocol changes, so authoritative requirements come from the current MCP specification and its changelog.

**Design.** A Server Card is a static metadata document that describes an MCP server and can be read without connecting to it. The proposal listed three pain points and three use cases, which pair up as follows.

| Pain point | Use case |
| - | - |
| Users must manually configure transport URLs for every server. | Autoconfiguration: IDE extensions configure themselves when pointed at a domain. |
| Clients cannot automatically discover the MCP servers available on a domain. | Automated discovery: clients and registries crawl domains, which enables ecosystem-wide server indexes. |
| Runtime discovery needs a configured transport and a live connection, so it cannot support domain crawling, indexing or pre-connection configuration. | Reduced latency: server information and metadata can be shown without opening each advertised endpoint. |

**Illustration.** The proposal's example is a restaurant that uses a reservations SaaS for MCP-powered bookings and a jobs SaaS for MCP-powered job listings. Every entity hosted on either platform gets its own Server Card from that platform. The restaurant advertises the two cards that concern it in an AI Catalog, the mechanism responsible for domain-level discovery, at `restaurant-a.com/.well-known/ai-catalog.json`. A client or registry that starts from the restaurant's domain can reach both cards through that catalog before it opens any transport.